An engineering director at an insurer inherits a codebase of several million lines that no one on the team fully understands, and he wonders whether any tool can work across all of it. Blitzy, listed under Coding tools in the Powered by Claude directory on claude.com, addresses this case. It describes itself as the first autonomous software development platform built for large, complex enterprise codebases. According to its listing, Blitzy ingests millions of lines of code and maps every dependency. It then orchestrates thousands of specialized agents to plan, build and validate production-ready code. The listing says Claude powers the core of this process, from relationally mapping entire codebases to writing, refining and testing code before handing it back to engineers. His team would be the ones to receive that tested code.